The `status` field of an enrollment returned by List Academy Enrollments tells how far a member got in a Claude Academy course. It is a nested object with a `type` field, not a plain string:

```json
"status": {
  "type": "enrolled"
}
```

Treat a `type` that you do not recognize as not completed. List Academy Enrollments is a beta Claude API endpoint that accepts an Admin API key with the `read:academy` scope. Only Claude Enterprise organizations can call it; it is unavailable to Claude Platform (Claude Console) organizations and to organizations with HIPAA readiness enabled.